"Only visit these six lumber yards," reads the prompt of a construction-estimating service that collects prices with `claude-sonnet-5`. Nothing else limits the browser, which can also reach a dashboard on the same machine and other servers on the company network.

The browser use tool (`browser_toolset_20260801`) drives a browser in your own environment, so the restriction is yours to build. Put the six domains in an allowlist enforced at the network layer, and re-check the host in your `navigate` handler after redirects. Block loopback, link-local, and private address ranges unless the task needs them; collecting public prices doesn't, and the block closes off the dashboard and the internal servers.

Running the browser yourself has another consequence. The lumber yards see the network identity of your executor, the application code that performs Claude's calls.